**Decision guide: matching an access question to a Compliance API call**

Questions about who can do what in a Claude Enterprise directory go to different parts of the Compliance API. RBAC below means role-based access control, and SCIM is the System for Cross-domain Identity Management.

**"Which groups exist?"** Call List Compliance Groups, `GET /v1/compliance/groups`, for a paginated list of RBAC and SCIM-provisioned groups. With a group ID already in hand, use Get Compliance Group. Both need `read:compliance_org_data`.

**"Who is in this group?"** Call `GET /v1/compliance/groups/{group_id}/members`, which needs `read:compliance_user_data`. Covering the whole directory means listing groups first and then making this call for each ID. Both lists page with `limit` and `page`, like the organization users endpoint.

**"Was this group made by hand?"** Read `source_type` on the group record: `direct` marks manual creation through claude.ai, and `scim` marks a sync from an external identity provider. The record also carries `id` (`rbac_group_...`), `name`, `description`, timestamps and `roles`, whose entries match the IDs from List Compliance Roles.

**"What can this role do today?"** Use List Compliance Role Permissions, which reports current grants.

**"When was the role assigned or a permission added?"** That is history, so query the Activity Feed for RBAC activity types, for example `rbac_role_assigned` or `rbac_role_permission_added`.

**"What did this member do?"** Take `user_id` from the member record. The Activity Feed, chat list and remote session list accept it. For local sessions and user-owned remote sessions, compare it with `user.id`. For agent-owned remote sessions, compare it with `started_by_user.id`, which carries a human's ID when one is recorded.